Digital Signage content folders in Zoom Rooms have no scope resource of their own in the Zoom plugin's granular OAuth scopes reference; they use the `digital_signage_library_contents` resource. Adding, updating and deleting a folder take the write scope, and getting a folder takes the read scope. Each is also listed with `:master` in place of `:admin`.

```
zoom_rooms:write:digital_signage_library_contents:admin
zoom_rooms:read:digital_signage_library_contents:admin
```